**Reading Claude's messages without handling tool results yourself**

You may want to log which tools Claude asks for while leaving tool execution to the SDK. Looping over a tool runner does this. The runner, a beta feature, hands you one Claude message at a time. If a message requests a tool, the runner runs it, returns the output to Claude automatically and then yields Claude's next message. In the PHP SDK, where `$runner` comes from `$client->beta->messages->toolRunner(...)` and `BetaToolUseBlock` is imported from `Anthropic\Beta\Messages`:

```php
foreach ($runner as $message) {
    foreach ($message->content as $block) {
        if ($block instanceof BetaToolUseBlock) {
            echo "[Tool call: {$block->name}]\n";
        }
    }
}
```